The Claude classification recipe, found at https://platform.claude.com/cookbook/capabilities-classification-guide, outlines in detail how to use a vector database to run similarity searches over a dataset of examples and retrieve the most relevant ones for a given query. That retrieval approach has been shown to improve accuracy from 71 percent to 93 percent. It applies to support ticket routing when requests vary too much for one prompt's examples to cover.